**What a folder-limited WSL Code session can still reach**

Shell commands in a WSL Code session of Claude Desktop on 3P (third-party deployments) can read Windows drives through `/mnt` even when an administrator has limited Claude's folders. Such a session depends on two programs in the distro, bubblewrap and socat. Its sandbox and `blockReadsOutsideWorkingDirectories` can both be taken away by other configuration, including Claude Code's server-managed settings. These conditions describe WSL sessions that run under the `allowedWorkspaceFolders` key.